**Background sound that stops after 10 idle minutes**

If the background noise of a theme goes quiet in the Claude Desktop app's Code tab after 10 minutes without input, that is the expected pause, and it returns with the next input. It also plays only while the session's window is focused. This continuous sound is the theme's `ambience`, defined in the `sound` that a Claude Code mod gives `$.theme.set` (v2.1.329 or later). Mods describe theme sounds but cannot fire them: the Desktop app plays each one itself at fixed moments. The terminal, the VS Code extension, and the mobile app play no theme sound.